**Which install route fits your editor? A guide to the Claude Code extension**

The Claude Code extension puts a chat with Claude inside your editor. It installs in VS Code, in Cursor, and in other editors built on VS Code. Pick the route by the editor you use.

| Your editor | Route |
|---|---|
| VS Code | Open `vscode:extension/anthropic.claude-code`, then click **Install** on the page that opens. |
| Cursor | Open `cursor:extension/anthropic.claude-code`, then click **Install** on the page that opens. |
| Another editor built on VS Code | Get the extension from Open VSX at https://open-vsx.org/extension/Anthropic/claude-code. |

The first two links differ only in the prefix before the colon: `vscode:` for VS Code and `cursor:` for Cursor. Both end in the same identifier, `anthropic.claude-code`. VS Code must be version 1.94.0 or later.

Open VSX is an extension marketplace, and it is the option for people whose editor is built on VS Code but is neither of the two editors with a dedicated link.

One caveat concerns marketplaces. Anthropic submits its extensions for publication to two of them, the Visual Studio Marketplace and the Open VSX Registry. Extension marketplaces, Open VSX included, are third-party software, and Anthropic doesn't endorse, maintain, or audit them. Submitting the extension is Anthropic's part, and it does not amount to vouching for the marketplace.